**Q: We're a nonprofit with a thin procurement team. How did Prosper Global get through vendor review for Claude, and did having two products mean two sets of paperwork?**

Prosper Global worked under a single set. It uses the Claude Enterprise interface for day-to-day work and the Claude API for production work such as automated grading, and both fall under one set of commercial terms and one Data Processing Agreement with Anthropic. The team completed its vendor security review forms and a formal privacy impact assessment from Anthropic's published documentation. Nayid Orozco, Prosper Global's AI Solutions and Delivery Manager, credited the single-provider arrangement with saving time: "For a nonprofit that does not have a large procurement or security team, that consolidation genuinely shortened the review."